Checking a model's lifecycle is worthwhile before maintaining a desktop agent on an earlier, beta computer use version (`computer_20251124` or `computer_20250124`). Where Anthropic operates the platform, Claude Sonnet 4, Claude Sonnet 4.5, Claude Opus 4 and Claude Opus 4.1 are retired, and Claude Opus 4.5 is deprecated. A platform run by a partner keeps a retirement schedule of its own. The place to find dates and a recommended replacement is Claude's Model deprecations page.